**Rolling out `@Claude` across many Grid workspaces**

A company that wants `@Claude` across its Slack Enterprise Grid splits the work between two sides. On the Slack side, an Org Owner or Org Admin does one organization-wide install of the Claude app and then adds it to every workspace where Claude will be used. On the Claude side, an organization Owner enters one code that links the entire Grid. That code is the Grid-wide pairing code, the last piece of Claude Tag's Enterprise Grid setup.